**"MCP Connector Unavailable" error in the Prior Authorization Review skill**

"MCP Connector Unavailable" is the error that the Intake & Assessment subskill tells Claude to display when a required healthcare data connector cannot be reached. The Prior Authorization Review skill in anthropics/healthcare needs all three MCP connectors to function: CMS Coverage, ICD-10 and NPI. The message asks the user to configure the missing connectors and points to the README Prerequisites for setup instructions. Claude then exits the subskill and returns to the main menu.